# Postmortem: A Tool Rollout That Broke Prompt Caching in a Claude API Service

**Summary.** In this illustrative incident, a travel-booking assistant built on the Claude API lost its prompt cache hits after a release, although nobody had edited the system prompt or its caching marker.

**Setup.** The service sent tool definitions in `tools` and one long system prompt with a breakpoint (a `cache_control` marker) on its last text block:

```json
"system": [
  {"type": "text", "text": "<booking instructions>", "cache_control": {"type": "ephemeral"}}
]
```

Since `tools` renders ahead of `system`, this one marker cached the tool definitions and the system prompt together.

**Investigation.** The team began by tracing how the prompt was assembled. They located the code that built `system`, `tools` and `messages`, listed each input feeding those three fields, and noted how often each one changed. Two inputs to `tools` turned out to vary between requests:

1. New code swapped one tool for another depending on the page that the traveler was viewing.
2. A new serializer wrote the JSON keys of the tool definitions in an inconsistent order.

**Root cause.** Prompt caching is a prefix match on exact bytes. The cache key is derived from the rendered prompt up to the breakpoint, and a single differing byte invalidates every breakpoint at that position or later. A different tool in the list and a reordered JSON key both count as such a difference, just as a changed timestamp would. Because these differences sat in `tools`, at the front of the prompt, the system prompt behind them was invalidated too.

**Fix.** The service now sends the same tool list on every request, with keys serialized in a consistent order. The marker stayed where it was.